A startup tuning a Claude-powered game-dialogue generator agreed on a spending ceiling for eval runs. Its developer tracks cost with a rough mental tally and intends to halt the moment the limit arrives.

When cost is a guardrail in hill-climbing, the loop of changing an app and rerunning a fixed eval, spend gets recomputed every round. The total comes from the `results.jsonl` files plus the billed usage on any failed attempts recorded in `errors.jsonl`. That cumulative figure is checked against the ceiling set before the loop began.

The ceiling works as a decision point, neither ignored nor treated as a wall. If the next round would exceed it, whoever runs the loop asks the user first. If the score on held-out test cases is clearly still climbing at the limit, the user should be offered the option to continue before the loop stops.